**Q: CI is green on my terraform-provider-anthropic PR, so apply behaviour must be unchanged, yes?**

No. The Anthropic Terraform provider's REVIEW.md says that nothing in CI sees the breaking-change class "the same plan applies differently", so users meet it in production. Its examples are:

- A value sent to a different API field or endpoint, or a request body that changed shape.
- `Delete` no longer treating a 404 as done.
- `Read` no longer dropping a resource that is gone.
- Changed credential and endpoint resolution: the precedence among `api_key`, `auth_token`, `profile` and the `ANTHROPIC_*` variables, a variable no longer read, base URL handling, or an added or dropped check on which organization or workspace the credentials act in.